# Decision Guide: Does the Benevity Connector in Claude Fit Your Need?

The Benevity connector opens Benevity's database of verified nonprofit organizations to Claude for discovering and researching charities. Work through these questions to see whether it suits your task.

**Are you on a paid Claude plan?**
The connector is offered to all users of Pro, Max, Ultra, Team, or Enterprise. If you are on one of those plans, continue. Lacking a Benevity login is no obstacle, because neither a Benevity account nor authentication is required.

**Do you want to learn about nonprofits, or send them money?**
Learning about them is the connector's job. Sending money is not: the connector is limited to research, and Claude cannot process a donation through it. Anyone ready to give should visit the nonprofit's website directly.

**Are you choosing organizations for a company program?**
Corporate giving is a fitting use. A request such as "Find verified nonprofits focused on STEM education for workplace giving programs" puts the connector to work on identifying candidates.

**Does the freshness of the information matter?**
Claude reaches Benevity's database in real time, and the organization profiles in it are updated regularly.

| Need | Fit |
|---|---|
| Discover or research verified nonprofits | Yes |
| Identify candidates for workplace giving | Yes |
| Use it without a Benevity account | Yes, on a paid Claude plan |
| Donate inside Claude | No, go to the nonprofit's website |